An active model in the Opus line is what the example response for Get a Model describes, through `"lifecycle": "active"` and `"line": "opus"`. The readable name appears as `"display_name": "Claude Opus 5.5"`, written with spaces and a period. The identifier for that model uses hyphens instead: `"id": "claude-opus-5-5"`. Get a Model is the Claude Models API endpoint at `GET /v1/models/{model_id}`.